**Q: `/rewind` in Claude Code said "Restored the code, but skipped 2 files." Did the whole rewind fail?**

No. A `/rewind` code restore has two messages that are easy to confuse, and yours is the milder one.

`Restored the code, but skipped N files` is a warning. Claude Code skipped one or more tracked paths instead of writing or deleting through them, and it left the skipped files untouched.

`No files were restored` is an error. It means the restore put nothing back at all.

In your case, two files still hold whatever they contained before you ran `/rewind`, so those are the ones to look at and handle separately.